For an agent that should run in the cloud with limited network access, Rust code for Claude Managed Agents (beta) builds the request from the inside out. The network setting comes first, naming any hosts the agent needs through `.allowed_hosts([...])`. A cloud config wraps it, a named create request wraps the config, and the response supplies the ID. The types involved are `BetaLimitedNetworkParams`, `BetaCloudConfigParams` and `EnvironmentCreateParams`.

```rust
let network = BetaLimitedNetworkParams::new(); // hosts go in .allowed_hosts([...])
let cloud = BetaCloudConfigParams::new().networking(network);
let params = EnvironmentCreateParams::new("my-dev-env").config(cloud);
let environment_id = client.beta().environments().create(params).await?.id;
```